**Five business questions in the Claude Code ROI guide**

Kashyap Coimbatore Murali wrote "A quickstart to measuring the return on your Claude Code investment", a guide kept in Anthropic's claude-code-monitoring-guide repository on GitHub. Among its contents is pseudocode that turns Claude Code telemetry (the OpenTelemetry data that the tool emits) into answers to five sample questions:

1. What is the ROI on Claude Code per developer?
2. How does developer tenure correlate with effective Claude Code usage?
3. Should the organization switch from pay-as-you-go to subscription plans?
4. Where are developers getting stuck?
5. How does Claude Code affect MTTR for bug fixes?

The first and last questions both end in a ratio. For ROI, the pseudocode identifies each developer by `user.account_uuid` and totals four metrics per person: `claude_code.cost.usage`, `claude_code.pull_request.count`, `claude_code.commit.count` and `claude_code.lines_of_code.count{type="added"}`. Total cost divided by commit count gives the average cost per commit, and total cost divided by lines added gives the average cost per line.

For MTTR, which the pseudocode computes as the average resolution time of bugs, Jira bug-resolution data is joined with Claude Code usage. Usage counts as bug work when `claude_code.user_prompt` contains "bug" or "fix", or when a session's issue ID appears in the bug data. The improvement ratio is MTTR without Claude over MTTR with Claude.

The guide cautions that actual usage patterns depend on four things. Workflow complexity ranges from simple bug fixes to architectural reviews. Developer preferences differ, since some use "ultrathink" for complex analysis and others prefer iterative conversations. The project may be in initial development, maintenance or refactoring, and teams may work individually or pair program with Claude. Its advice is to feed the telemetry into the organization's own value assessment framework.